**Q: How do I customize the toolbar or draw on someone's shared screen with the Zoom Meeting SDK?**

Both jobs use Windows-only controllers, which are feature objects fetched from the meeting service. As listed in the Zoom plugin's singleton hierarchy guide (anthropics/knowledge-work-plugins), `IMeetingUIController` handles SDK UI window control and toolbar customization, and its getter is `GetUIController()`. Drawing and annotation on shared content belong to `IAnnotationController`, from `GetAnnotationController()`.

Two related controllers are also limited to Windows. `IMeetingRemoteController`, from `GetMeetingRemoteController()`, provides remote control of shared content. `IMeetingIndicatorController`, from `GetMeetingIndicatorController()`, covers UI indicators and status. The first two getters omit the word "Meeting", while the last two include it.